A Go developer calling the Claude API can cache tools and the system prompt together with a single marker. The marker belongs on the final system block. This works per block because the Anthropic Go SDK models the system prompt as a slice of text blocks: the field is `System`, typed `[]anthropic.TextBlockParam`, and the marker is the block's `CacheControl` field.

```go
System: []anthropic.TextBlockParam{
    {Text: "You are a helpful assistant."},
    {Text: longSystemPrompt, CacheControl: anthropic.NewCacheControlEphemeralParam()}, // last block
},
```